**A successful request is not a coverage test**

For a company's internal developer wiki, a platform engineer keeps a table of Claude features and their data-handling status. His shortcut is to send a test request with each feature and tick every column if it succeeds. The latest test has Claude Haiku 5.5 click through a furniture catalog, and it goes through.

The shortcut gives a wrong answer here. That request used the browser use tool, declared in the Messages API as:

```json
{"type": "browser_toolset_20260801"}
```

The tool is not HIPAA eligible and is not covered under HIPAA readiness. Requests that include it are nonetheless not blocked, so success says nothing about HIPAA coverage.

His row should read "Not eligible" for HIPAA. The zero data retention column is separate and reads "Eligible", with restrictions that apply to Covered Models.